The move to Claude's unified Plugins page leaves existing connectors, skills, and plugins installed, and you can go on using them. For that reason most users and most organizations have nothing to do. One exception concerns Team and Enterprise organizations with Skills turned off: their admins need to turn on Skills before November 30, 2026 if they want plugins to keep working in the Claude Desktop app.